**Q: Which file formats do Anthropic's ready-made skills handle? And what if mine isn't on the list?**

Agent Skills are reusable packages of instructions, metadata and optional scripts that Claude uses automatically when relevant. Anthropic's pre-built Agent Skills on Claude Platform cover four file types:

- PowerPoint
- Excel
- Word
- PDF

For anything beyond those, there are Custom Skills, which you write yourself and upload to your workspace. If your task is a quarterly deck or a budget spreadsheet, a pre-built skill already addresses the format. If it's your company's own configuration format or a house procedure, that's material for a Custom Skill that you author.